**What the browser is still for in Claude for Government**

Signing in, viewing their account, and administering are the only things people do in a browser after an agency leaves Claude for Government Web. Working with Claude itself happens elsewhere: Chat, Cowork, and Code all run in an app that the agency's IT team deploys. That app is Claude Desktop, connected to Claude for Government, and every user who moves from the web app needs it.